Approval for Anthropic's Cyber Verification Program belongs to an organization, while calls to Claude may come from an AWS account whose owner Anthropic can't identify. Something has to connect the two before the extra access from the program can apply in that account. On Claude Platform, the connection is called a linked cloud account: an AWS account, Google Cloud project, or Azure subscription that the organization has proved it administers.